Your code may get a token back with a refusal even though the request asked the Claude API to handle retries itself. The reason is that both server-side fallback betas, `server-side-fallback-2026-06-01` and `server-side-fallback-2026-07-01`, double as fallback credit betas. When you later send that fallback credit token, leave `fallbacks` off the request, since the two aren't accepted together.